**What limits the amount of retrieved material Claude can use**

When a retrieval augmented generation (RAG) system pulls passages from a knowledge base and hands them to Claude, only so much of that material can be put to use. The factor that sets this amount is the size of the model's context window. With a bigger window, the model makes fuller use of what was retrieved and the system performs better. Both the expected answer and the generated answer agreed on this point in a test from the Claude Cookbook's RAG guide of July 2, 2024.